**`clear_at` trigger in agent loops**

`"clear_at": "next_user_message"` clears a Claude API system message as soon as any user-role message follows it. The trigger is the role, not human authorship: a user message made up solely of `tool_result` blocks qualifies. In an agent loop, that means the reminder below is gone once the harness returns the output of the next tool call.

```json
{"role": "system", "clear_at": "next_user_message", "content": "Check the exit code before continuing."}
```

The field requires the beta `mid-conversation-system-clear-at-2026-08-21`.